An engineering manager, Anan Chanda, has to explain to her developers what happens between opening a pull request and seeing security comments on it. The README of the claude-code-security-review GitHub Action describes five steps.

When the pull request is opened, Claude first analyzes the diff, the set of changes, to understand what was modified. It then reviews those changes in context, working out their purpose and possible security implications. In the third step, findings are generated, each with a detailed explanation, a severity rating and guidance on remediation. Fourth, filtering removes findings that are low-impact or prone to being false positives, which reduces noise. The remaining findings are posted last, as review comments attached to the specific lines of code concerned. Anan tells her team that what they see has already passed through the filter.